Staff at an animation studio need a render-queue viewer, and everyone who will use it belongs to the studio's Claude Console organization. The developer has been rotating colleagues through the 10-person tester list to avoid a formal approval.

The rotation can stop. A Sign in with Claude OAuth app (beta) that only your own Console organization's members use needs no review to go live. On the app's **Settings** tab, under **Who can link**, select the organization and save. The status reads **Active**, and nobody outside the organization can sign in.

If a later change to the app is under review, members can still sign in during that review. One warning applies if the studio ever invites outside freelancers: opening the app to other people can stop members from signing in until Anthropic approves it.